**Workload guide for programmatic tool calling**

Programmatic tool calling, where Claude invokes tools from a script in a code execution container (Claude API, `code_execution_20260120` or later), is a strong fit for three workload types:

- Fan-out or parallel operations across many items, such as checking 50 endpoints or looking up 20 records.
- Large tool results that can be filtered, aggregated or summarized before reaching Claude's context.
- Agentic search and retrieval dominated by iterative querying and result filtering.

Tools that require immediate user feedback between calls are a weak fit.